**Where's the waitlist for Claude Managed Agents? I assumed a beta means I have to apply and get approved first.**

There is no application for the main product. Claude Managed Agents is in beta, but you can use it with either sandbox type without applying to join: a cloud sandbox that Anthropic manages, or a self-hosted sandbox on infrastructure you control. A few prerequisites still apply. You need credentials for the Claude API or for a cloud platform that offers Managed Agents, a beta header on each request to a Managed Agents endpoint, and an organization without HIPAA readiness enabled. MCP tunnels and dreaming are different: those two features sit in a more limited research preview that does need an access request.